**Why a list response needs a wrapper class in Java**

Holding a generic list in a class field is what makes schema derivation work for Claude structured outputs in Java. Class metadata records the field's generic type, so the Claude Java SDK can build a schema from `BookList.books` declared as `List<Book>`. Declare the identical type as a local variable and no valid schema can be derived. The cause is generic type erasure, which applies in scopes other than fields.

```java
static class BookList {
    public List<Book> books;   // generic type retained
}
```